After a hackathon, a team lead finds an experimental add-on still listed in the company's Anthropic organization and wants it gone. He copies an earlier Go call that had three arguments, guesses at a struct for the third, and the compiler rejects it.

Removing an organization's plugin with the Anthropic Go SDK needs just two arguments. `client.Organization.Plugins.Delete` takes the context and the plugin ID as a string, with no params struct, unlike the `Get` and `Update` methods beside it.

```go
deleted, err := client.Organization.Plugins.Delete(ctx, pluginID)
if err != nil {
	return err
}
```

The SDK sends DELETE /v1/organizations/plugins/{plugin_id}. The value in `deleted` has the type `*anthropic.DeletedPlugin`, not `*anthropic.Plugin`, so a variable declared for a regular plugin can't hold it.